**Q: Was there ever a guided way to set up an MCP server in Claude Code?**

There was, starting with Claude Code 0.2.32, which added an interactive MCP setup wizard. Running this command added MCP servers through a step-by-step interface:

```bash
claude mcp add
```

The wizard did not stay the preferred method. Claude Code 0.2.108 deprecated the MCP wizard interface in favor of other MCP commands. Before that deprecation, version 0.2.36 had added `claude mcp add-from-claude-desktop` for importing MCP servers from Claude Desktop and `claude mcp add-json <n> <json>` for adding them as JSON strings.